Three requests land on a Zoom integration engineer's desk in one morning. A manager wants to look at how staff are sorted into sets, an administrator wants to change those sets, and a colleague wants to handle them for a sub account. She has to match each request to a permission.

Zoom's classic OAuth scopes, the named permissions an app holds, have a Group category with exactly three entries. The Zoom plugin for Claude lists them in its classic scopes reference in the `anthropics/knowledge-work-plugins` repository. `group:read:admin` is described as "View groups" and fits the manager. `group:write:admin` is described as "View and manage groups" and fits the administrator. `group:master` is described as "View and manage sub account's groups" and fits the colleague, because it is the one whose description names sub accounts.